library-video-edit and library-video-edit-megascenes are the two skills included in Video Editor AI, a plugin in the Claude marketplace. Their descriptions are identical. Each skill is meant for use when a person wants an edited MP4 from their own video. Both tell Claude to create the finished file with MegaScenes and then give the person its file link.